A medical writer is preparing background for a review article. She needs published biomedical papers, manuscripts posted ahead of peer review, and a way to reach journal publications, and she wants to know where Claude would get each one.

Anthropic's Bio-Research plugin covers these needs with MCP servers, its data sources and tools, each labeled with a category placeholder that begins with `~~`. Three sit under `~~literature`:

- The U.S. National Library of Medicine server searches biomedical literature and research articles.
- A deepsense.ai server accesses preprints from bioRxiv and medRxiv.
- Consensus offers AI-powered search and synthesis of peer-reviewed research.

A fourth server, from John Wiley & Sons, falls under a separate placeholder, `~~journal access`, and provides access to academic research and publications. The plugin's CONNECTORS.md file is where she can check which tools are connected.